A paralegal at a shipping company spends most of each quarter's post-meeting week fixing headers and copying out resolution wording. She wonders whether a drafting tool would take the document as seriously as her general counsel does.

The board-minutes skill in Anthropic's corporate-legal plugin states its position directly: "Board minutes are a legal record." According to the skill, minutes need to be accurate, complete, and in a format that will hold up under scrutiny. It names three examples of such scrutiny: a financing due diligence review, a regulatory inquiry, and an M&A data room.

The skill drafts minutes in the user's house format, the company's own style learned from its seed minutes. Its stated aim is that the user spends time "reviewing and correcting, not formatting and re-typing."